Claude Platform OAuth, the foundation for Linked billing apps, carries the status of a Beta Service. Anthropic provides it as prerelease software under two sets of terms: the developer's agreement with Anthropic (the Commercial Terms of Service are one example) and the Service Specific Terms. While the beta lasts, its endpoints, its parameters, and its behavior are all subject to change, and it might not be suitable for production use.